Every Claude model comes with multilingual support, the capability to take prompts and produce replies in languages beyond English. It covers recent models such as `claude-fable-5-2`, `claude-opus-5-6`, `claude-sonnet-5-6` and `claude-haiku-5-5`, along with earlier ones such as `claude-sonnet-4-6` and `claude-opus-4-5-20251101`. Availability on all models does not mean equal results in all languages: performance varies by language and is particularly strong in widely spoken ones, so test the languages that matter to your use case.